For a suspected copy of a copyrighted work, the first-pass questions concern ownership, registration, access, substantial similarity and fair use, with the safe harbor under the DMCA (Digital Millennium Copyright Act) considered where it applies. That checklist produces flags for a lawyer to weigh and stops short of a conclusion. It is the copyright branch that Claude is told to follow in infringement-triage, a skill of the ip-legal plugin in Anthropic's claude-for-legal GitHub repository.